`prompt.id`, the identifier that ties Claude Code's OpenTelemetry events to a prompt, is not unique to one `user_prompt` event. A `user_prompt` event whose `delivery.mode` is `mid_turn` records a prompt that Claude Code took from the queue during a turn, and it carries the `prompt.id` of that running turn. Several `user_prompt` events can therefore share one value. The `delivery.mode` attribute requires Claude Code v2.1.324 or later.